Chloe, an IT administrator at a small studio, types `/plugin marketplace` in Claude Code to manage her plugin catalogs, and nothing seems to happen.

That is expected: on its own, `/plugin marketplace` (alias `market`) does nothing visible. In an interactive terminal session it needs `add`, `list`, `update` or `remove`:

```text
/plugin marketplace add your-org/your-marketplace
/plugin marketplace list
/plugin marketplace update your-marketplace
/plugin marketplace remove your-marketplace
```

`add [source]` adds the source and reports the result; without a source it opens the **Add marketplace** input. `list` prints marketplace names inline. `update [name]` and `remove [name]` open the **Marketplaces** tab and, given a name, refresh or remove that marketplace there. `market rm` and `marketplace rm` also remove. Removing a marketplace from the last scope that declares it uninstalls its plugins.